"Use the pdf library to process the file" is a weak instruction in an Agent Skill because it takes for granted that the library is already installed. Skill authors shouldn't make that assumption. A stronger version names the package, gives Claude the install command and then shows Python code that uses it. For PDF work that means stating `pip install pypdf` as the required package step, followed by:

```python
from pypdf import PdfReader
reader = PdfReader("file.pdf")
```

On the Claude API, where packages can't be installed at runtime, the author should verify that the package is available.